**MCP Tool Search (Claude Code)**

MCP Tool Search is a context-saving mechanism in Claude Code that defers the schemas of MCP (Model Context Protocol) tools until they are needed. At startup, only tool names and server instructions load. When Claude decides to use a specific tool, it fetches that tool's full schema on demand. As a result, idle MCP servers do not consume much context.